The system prompt for a greenhouse-sensor platform's coding agent begins, "You are helping with the firmware team's repository." Asked to support a new humidity probe, the agent copies an existing driver, adjusts a few lines and leaves the two nearly identical files side by side.

That result matches how Claude Fable 5.2 behaved in Anthropic's testing on small coding tasks. When a prompt presented the code base as another party's, or never mentioned ownership, the model tended to build onto the structure it found, even where that meant duplication. When told that the code was its own, it often consolidated duplicates and sometimes made related fixes unasked.

If restructuring is wanted, state ownership in the system prompt:

```text
You are the owner and long-term maintainer of this codebase, and its design is up to you.
```

Omit it if the firmware team wants minimal changes.